# Tutorial: a test fixture for a version-pinning interceptor in the Claude Java SDK

An interceptor is code that receives an outgoing `HttpRequest` and can rebuild it with `toBuilder()` before it is sent. This tutorial prepares a test for an interceptor that sets its own `anthropic-version` header, using the Claude API Java SDK release for API version `2026-10-21`.

**Step 1: build the input request.** A test has to construct the `HttpRequest` by hand, and hand-built requests are the ones that the new base URL rule touches. Requests produced by the SDK carried a base URL all along. In v2 you could leave it out and receive a request whose `baseUrl()` was `null`. The same code now throws an `IllegalStateException` from `build()`, so supply one:

```java
HttpRequest request = HttpRequest.builder()
    .method(HttpMethod.GET)
    .baseUrl("https://api.anthropic.com")
    .build();
```

**Step 2: consider what the interceptor receives in real use.** The client now attaches the default `anthropic-version` header before any interceptor runs. Under v2 the backend attached it afterward, so an interceptor had not yet seen it.

**Step 3: pick the header method.** Because the header is already present, `putHeader("anthropic-version", version)` adds a second value next to the default. The method that overrides the version is `replaceHeaders`:

```java
request.toBuilder()
    .replaceHeaders("anthropic-version", version)
    .build();
```

**Step 4: make the fixture realistic.** The request from step 1 has no version header, so it cannot reveal the duplicate that `putHeader` would cause. Add a default first, then pass the request to your interceptor and check that a single value remains:

```java
HttpRequest withDefault = request.toBuilder()
    .putHeader("anthropic-version", "2026-10-21")
    .build();
```